**`file` and `github_repository`: what replaces them when you self-host**

`file` and `github_repository` session resources belong to the cloud environment of Claude Managed Agents (beta), where Anthropic manages file and GitHub repository mounting. A self-hosted sandbox, which runs on your infrastructure, gives both up, and your own work takes their place. Where a cloud session could use `file`, you stage the input files yourself. Where it could use `github_repository`, you are responsible for mounting your GitHub repository.